A reviewer at an auction house questions a pull request that changes a single digit in a Compose file. Why commit an edit, he asks, when the number could be typed once at the prompt? The file describes the containers that link a lot-catalog MCP server to Claude.

The digit belongs to `--token-version`, an argument of the `setup` service in an MCP tunnel on Claude Platform (research preview) deployed with Docker Compose and programmatic access. Incrementing it, say from `--token-version=1` to `--token-version=2`, is how the tunnel token gets rotated, and the setup binary refuses to rotate if the value has not changed.

The change is made in `docker-compose.yaml` rather than on the command line so that the new value persists. Future runs of the setup component then read the updated number from the file.